Inspecting a run of a car-rental company's fleet-audit agent, a developer sees that a huge mileage export stops partway and comes with a file location. She assumes the remaining rows are lost and starts splitting the query into smaller pieces.

Nothing was discarded. Claude Managed Agents moves any output over 100,000 characters (roughly 25,000 tokens) from a built-in tool or an MCP (Model Context Protocol) tool into a file in the sandbox. What the agent receives in its place has two parts: a truncated preview and the file path. The agent can open that path with the `read` tool to see the full content.

`read` belongs to the prebuilt toolset, whose bare form enables all eight built-in tools:

```json
{ "type": "agent_toolset_20260401" }
```

The recommended setup turns `web_fetch` and `web_search` off unless needed, which leaves `read` available.